**Questions and answers: what `null` means in a beta Messages API response**

Several fields returned by `POST /v1/messages` are nullable, and `null` carries a different meaning in each.

*My response has `"diagnostics": null`. Did something fail?*
No failure is implied. The `diagnostics` field holds request-level diagnostics, and it is empty in two cases: your request didn't supply `diagnostics`, or it did and no prompt-cache divergence was detected.

*`diagnostics` is present, but `cache_miss_reason` inside it is `null`. Is that the same thing?*
It is different. That field explains why the prompt cache could not fully reuse the prefix from the request identified by `diagnostics.previous_message_id`. A `null` there marks a pending diagnosis: the background comparison had not completed when the response was serialized.

*Why is `stop_details` `null` when `stop_reason` has a value?*
The `stop_details` object adds structured information about why output stopped. It is `null` when the stop reason has nothing further to report.

*Can `role` be missing or vary?*
The generated message always has the role `"assistant"`.

*A refusal arrived with `recommended_model` set to null. Why?*
The server fills this field in `stop_details` when a fallback attempt could not be made, because the fallback model was overloaded or its rate limit was exhausted. It then names the fallback model that you can retry directly. Outside that situation the value is null.

*What about `resumption` on a refusal?*
It reports whether another model can take over the turn with a token, and it is `null` for requests that don't enable `resumption`. When it does have a value, expect `null` in both `fallback_credit_token` (the code that refunds a retry's cache-miss cost) and `fallback_has_prefill_claim` (the flag that selects the retry form).